Preparing a briefing in October 2024, a technology reporter wants to know why letting a chatbot run code should make its replies any more trustworthy, and which model is behind it. Anthropic gave its reasoning when it introduced the analysis tool, the Claude.ai feature for writing and running JavaScript, on October 24, 2024. The company said that the ability to process information and run code meant users got more accurate answers. It presented this as building on Claude 3.5 Sonnet, whose coding and data skills it called "state-of-the-art." The reporter would attribute both statements to Anthropic: the gain in accuracy and the description of Claude 3.5 Sonnet were the company's own claims at launch.